Max-width with percentage-based constraints, and auto-fit Grid columns with `minmax()`, are fluid replacements for CSS that fails on narrow screens. They address patterns such as `repeat()` with fixed pixel columns and containers given a fixed pixel width where max-width belonged. Absolute positioning built around particular viewport dimensions is another frequent cause of breakage. The shared problem is that fixed-width elements, inflexible grids or rigid containers cannot adapt as the screen shrinks. Finding these patterns and suggesting the replacements is something Claude Code can do, according to Anthropic's October 10, 2025 article "Build responsive web layouts".